**Foundry deployments as Claude fallback targets**

A deployment is what you name as the fallback when a Claude request on Microsoft Foundry is refused and retried elsewhere. Fast mode has its own model IDs on Foundry, so two rules govern the choice: the deployment must be of a different model than the one that refused, and it is named without `-fast`. Both rules hold for client-side fallback, where the Claude SDK's middleware sends the retry, and for retry code that you write yourself.